A cloud-migration agent works through long batches of tool calls, and its harness, the program driving the loop, adds "the user hasn't heard from you in a while" after each batch. The transcript now holds thirty copies. The developer considers deleting old ones, but prompt caching needs earlier messages to match byte for byte.

The Messages API offers a turn-scoped system message for reminders of this kind. It is a mid-conversation system message, a `"role": "system"` entry in `messages`, that renders for one turn and costs nothing afterward. The harness can issue its nudge after every batch of tool results, and the model, for example Claude Opus 5.6, receives just the newest copy. No message has to be removed from the history. An instruction meant to last is different: an ordinary mid-conversation system message applies from its position onward.